After inheriting an undocumented recording program, a contractor named Olu wants to read the declarations behind the types it uses. Some are enums and structures, others describe unprocessed media, and he would like to open the right file without searching the whole SDK folder.

The Zoom plugin in Anthropic's knowledge-work-plugins repository maps the definition headers of the Zoom Video SDK for Linux this way:

```cpp
#include "zoom_video_sdk_def.h"              // Structures, enums
#include "zoom_video_sdk_platform.h"         // Platform definitions
#include "zoom_sdk_raw_data_def.h"           // Raw data types
```

For structures and enums, Olu opens `zoom_video_sdk_def.h`. Platform definitions are in `zoom_video_sdk_platform.h`. The raw data types sit in `zoom_sdk_raw_data_def.h`, whose name starts with `zoom_sdk_` and lacks the word `video`, so a search for files beginning with `zoom_video_sdk_` would miss it.